# How to prepare an MCP server's CORS headers for the Claude Office add-ins

These steps apply to a remote MCP server used as a connector in Claude for Excel, PowerPoint, Word, or Outlook when the add-ins run through Amazon Bedrock, Google Cloud Vertex AI, Microsoft Foundry, or an LLM gateway. All connector requests come from `https://pivot.claude.ai`, so the browser throws away any response without CORS (cross-origin resource sharing) headers. Success in Claude Desktop or Claude Code is no guarantee here, because those two products don't enforce CORS.

1. **Allow the origin everywhere.** Send `Access-Control-Allow-Origin: https://pivot.claude.ai` or `*` on every response. Include error responses, or the add-in can't distinguish a `401` from a network failure.
2. **Let the preflight through.** Reply to the browser's `OPTIONS` request with a 2xx status, and don't ask for credentials on it.
3. **List the request headers.** `Access-Control-Allow-Headers` must contain each header that applies to your server:
   - `content-type` and `mcp-protocol-version`, which the add-in always sends
   - `mcp-session-id`, sent once the server has returned a session ID
   - `authorization`, sent after an OAuth sign-in or when the `headers` field of the server's entry sets it
   - every name in the entry's `headers`, always sent
4. **Spell out `Authorization`.** Under the Fetch specification, a `*` in `Access-Control-Allow-Headers` doesn't cover it, so name it if the server receives it.
5. **Expose the session ID.** If the server assigns session IDs, return `Access-Control-Expose-Headers: Mcp-Session-Id`. The add-in needs that header to read the ID and send it back.